Trend 7 of Anthropic's 2026 Agentic Coding Trends Report is titled "Non-technical use cases expand across organizations." In it, Anthropic anticipates that one of the most significant trends in 2026 will be steady growth in agentic coding used by functional and business-process teams. Those teams would use it to create their own solutions to problems they experience and to improve the processes they use every day.